**Distributing automation beyond a single settings file**

A platform engineer named Lena supports forty developers, and colleagues keep pasting her JSON snippets into their own Claude Code setups by hand. She wants the automation to travel with whatever it belongs to.

Claude Code hooks, the handlers that run automatically at lifecycle events, can be defined in user, project, and local settings files, and also in four shareable places:

- **Managed policy settings** apply organization-wide and are controlled by administrators.
- **A plugin's `hooks/hooks.json`** is bundled with the plugin and is active when that plugin is enabled.
- **Skill frontmatter** defines hooks inside the skill file.
- **Subagent frontmatter** defines hooks in the subagent file, active while that subagent is running.

Lena asks an administrator to put the company-wide check into managed policy settings, ships her formatter inside a plugin, and places a review-only check in her reviewer subagent's frontmatter.